**What does "indirect" mean in indirect prompt injection?**

*Beginner question. All my Claude Platform tools are ones I wrote myself, so where would an attacker even get in?*

Through the text that your tools carry back. Writing the tool yourself doesn't mean you wrote what it returns. A tool's output can contain content from sources outside your control, such as a ticket, an email, a build log or a fetched page. An attacker who can influence that content might embed instructions in it that try to redirect Claude. This is called indirect prompt injection: the instructions reach Claude by way of tool output.

It can happen with any tool, so check each of yours for text that someone else could have shaped, including a plain ticket reader or log viewer.